**Our hosting platform removed the material and never gave us a chance to push back. Does the ip-legal takedown skill treat that as something to raise with whoever sent the notice?**

It points you at the host instead. When respond mode (`/ip-legal:takedown --respond`) of the takedown skill in Anthropic's claude-for-legal ip-legal plugin assesses a DMCA takedown you received, one question is whether the host complied properly with §512(g), that is, whether you were given notice and an opportunity to counter. If the host acted without giving you that chance, the skill classes it as a separate issue with the host, not with the sender of the takedown. The triage memo records the finding on its own line, "Host compliance with §512(g)."